**Q: I was poking around Anthropic's knowledge-work-plugins repo and saw a Zoom folder. Does it have anything on putting a Zoom meeting inside my own website with my own interface around it?**

It does. The Zoom plugin, a partner-built plugin in the GitHub repository anthropics/knowledge-work-plugins, includes a use-case guide titled "Custom Meeting UI (Web)". Its subject is building a custom video user interface around a real Zoom meeting in a web application. The file is at `partner-built/zoom-plugin/skills/general/use-cases/custom-meeting-ui-web.md`. It names the skill to use for the job, explains why Zoom Meeting SDK Component View fits, sketches a minimal architecture and flow, gives a short JavaScript example, and lists common failure points.